A private Claude profile doesn't necessarily hide everything from members of the owner's organization. If the owner belongs to a Team or Enterprise organization, people in it may see the owner's username, account name, photo, and the artifacts the owner has shared there, even while the profile is private. Claude profiles and usernames (public @names on Claude) are in beta on Ultra plans.